Setting up Claude Code hooks as approval gates starts with a written list of the approvals that the change process requires. Engineering leadership, working with change management and compliance, lists the human approval gates that must survive, such as change management sign-off, release authorization, and edits to protected paths. The platform engineer then expresses each gate as a hook, a script that runs before Claude acts and can allow, ask, or block. Each gate also defines what counts as approval, whether an approved change ticket or the release manager's sign-off.